**Q: I assume that if any one connector is down, the whole call list fails. True?**

A: Only for HubSpot. The `call-list` skill in Anthropic's Small Business plugin treats these three connector failures differently. If HubSpot is unreachable, it stops and tells the owner, because lead scoring requires CRM data. If Mail is unreachable, it skips the email context and the follow-up drafts, still runs calendar blocking, and adds this note to the output: "Mail not connected — email context and follow-up drafts skipped". If Google Calendar is unreachable, the skill skips calendar blocking and notes that it did so. A Mail or Google Calendar outage removes part of the workflow, while a HubSpot outage ends the run.